`error_code(e)` is a small Python helper that you define to pull the thread error code, such as `thread_not_found`, out of an `anthropic.APIStatusError`. It supports hand-written code for message threads, the Claude Messages API beta that stores a conversation for a short time.

```python
def error_code(e: anthropic.APIStatusError) -> object:
    body = e.body if isinstance(e.body, dict) else {}
    return ((body.get("error") or {}).get("details") or {}).get("error_code")
```

The `isinstance` test covers a body that isn't a dictionary, and each `or {}` covers a missing or empty level. An error without a code produces `None`.